**Reusing a connection that is already open**

Keiko has spent the morning sending individual calls to her Model Context Protocol (MCP) server through mcpdo, on a connection named `@my-server`. Now she wants twenty calls running at once for thirty seconds, and she would rather not set up a fresh connection for it.

mcpdo is one of the three front ends to MCP Inspector load testing, and it targets an open connection, running the test inside the daemon:

```bash
mcpdo @my-server tools/call search query:=mcp --load --load-concurrency 20 --load-duration 30
```

Here `search` is the tool and `query:=mcp` is its argument. `--load-concurrency 20` caps the calls in flight at 20, and `--load-duration 30` stops starting calls after 30 seconds. The settings, defaults and summary fields mean the same as in the Inspector's CLI. `--output` and `--load-workers` are CLI only.